The first version of a radio station's scheduling backend replaced tomorrow's playlist the moment its agent requested it, with no check in between. The replacement is a PHP function on the station's own server, offered to Claude Managed Agents (the PHP SDK's `$client->beta` namespace) as a custom tool, meaning a tool that your code runs. Each request arrives as an `agent.custom_tool_use` event, and the event's `evaluated_permission` field says what the backend may do with it.

When the value is `ask`, the call has to be confirmed before the function runs, so the playlist stays untouched until then. When the value is `deny`, the backend does two things less than usual: it doesn't run the function, and it doesn't send a `user.custom_tool_result` for that call, not even a refusal message. The handler therefore reads `evaluated_permission` first, ahead of any work.